A `tool_result` block is the only place in a Claude conversation for text that other people can edit and that the user would not expect Claude to trust. That covers instruction files such as `AGENTS.md` or `CLAUDE.md`, and stored memory, starting with the very first version. Such text stays out of system messages, which Claude follows as the developer's own instruction. It also stays out of the text of user messages and, in new conversations, out of the top-level `system` field.